A Java service for a hiking-trail directory has Claude Opus 4.5 turn ranger reports into records of a fixed shape. It inserts each result straight into the database with no check, and its schema was pasted from an older API specification.

The service relies on structured outputs, which hold the reply to a schema; strict tools do likewise for tools. On Claude Opus 5.6, Messages API code using either must handle output that fails the schema and remove nonstandard schema keywords such as `nullable`. That holds when migrating from Claude Opus 5.5, 5, 4.8, 4.7, 4.6, 4.5, 4.1, Claude Sonnet 5.5, or Claude Sonnet 5.

Coming from Claude Opus 4.5 or 4.1 adds a rename: `output_format` becomes `output_config.format`. Java and PHP spell it `outputConfig.format`, Ruby `output_config.format_`, and C# and Go `OutputConfig.Format`.